**`bypassPermissions` mode in Claude Code**

`bypassPermissions` is the Claude Code permission mode that skips permission prompts. The skipping extends to writes to protected paths such as `.git` and `.claude`. Two limits remain: the actions that no mode auto-approves are excepted, and the cross-session messaging safeguards still apply. Use this mode only in isolated environments, like containers or VMs, where Claude Code can't cause damage.